Every tool in the Invezgo connector for Claude is read-only. According to its Claude marketplace listing, the connector never places orders, moves funds or changes the user's account. It retrieves Indonesia Stock Exchange (IDX) market data and reads account information such as the portfolio and watchlists, so that Claude can answer questions about the market and analyze the user's positions.